**I added cache_control to my Claude API request and got no error, so caching must be working. Right?**

Not necessarily. Prompt caching has a minimum content length, and content below it is simply processed without caching. No error is returned, so a successful response doesn't confirm that anything was cached.

Check the response's `usage` instead. When the content was too short, `cache_creation_input_tokens` and `cache_read_input_tokens` will both be 0.

If you see those two zeros, compare your content's length with the minimum for your model. The figure varies by model, and for Claude Haiku 4.5 it is 4,096 tokens. It counts the sum of all messages and blocks you're trying to cache rather than any single block.